**Q: New to this. When Claude says "click here" with computer use, what actually moves the mouse? Does the SDK include that?**

Your own code does it. In a subclass of the computer toolset, the beta class in the Anthropic Python and TypeScript SDKs, each action method can be a single line that hands the work to a backend. The backend isn't part of the SDK. It's a wrapper that you write around whatever controls the desktop, such as a VNC client or xdotool. Your `left_click` method, for instance, passes the click along to that wrapper. A minimal VNC example in Python and TypeScript is available and makes a good place to start, but it isn't meant for production.